**Why the proxy's machine or pod should have narrow permissions**

Permissions granted to the machine or pod that hosts a self-hosted Agent Proxy can extend to requests from Claude Code sessions. On AWS, a request the proxy signs as that identity acts with the identity's permissions. On Google Cloud, the same is true of a request carrying a token the proxy obtained as that identity. This credential source is the proxy's own cloud identity, and its access should be limited to what sessions actually require.